**Q: What do I need in hand before starting the chatbot setup guide in the Zoom plugin for Claude?**

The guide, "Chatbot Setup - Complete Working Example" in the team-chat skill of the partner-built Zoom plugin (anthropics/knowledge-work-plugins), lists three prerequisites. First, you should have finished the environment setup. Second, you should have obtained five credentials: the Bot JID (the bot's chat address), the Client ID, the Client Secret, the Account ID and the Secret Token. Third, you should have created a `.env` file that holds those credentials. The example code reads values such as the client ID and the bot's JID from environment variables.